SEP-2640, the Model Context Protocol (MCP) Skills Extension created on 2026-04-23, dropped skill archives partly because unpacking is an attack surface disproportionate to the benefit. Extracting a remote server's archive safely means defending against decompression bombs, path traversal, links resolving outside the skill directory, case- and Unicode-normalization collisions that silently overwrite `SKILL.md`, setuid and setgid bits, and non-regular file entries such as device nodes. Every host would need the whole checklist right, and one mistake would leave it exploitable by any server it connects to. Individually addressable resources have no comparable surface.